**The Claude Code VS Code extension with Claude for Government**

The Claude Code VS Code extension runs a copy of Claude Code that follows the managed settings an administrator deploys for Claude for Government (early access). That copy must also meet the minimum version, 2.1.336. The version of the copy bundled with the extension is the extension's version number in VS Code's **Extensions** view. Extension users who sign in through the gateway in a terminal need the standalone Claude Code command-line tool.